Anthropic's token check affects how long a revoked connect token's connections survive on a Claude Enterprise MCP tunnel. A connect token is what a cluster or host uses to connect to the tunnel. While the check is running normally, connections that were open at the time of the revoke end within about 5 minutes. During an outage of the check, they end within 1 hour. In both situations the revoked token can't open new connections.